Noor contributes to a robotics library and signs her commits with an SSH key file. When Claude Code finishes a bug fix and tries to commit it, Git stops with `No private key found`. She has been retyping each commit in another window.

Bash sandboxing explains the failure. Claude Code runs Claude's shell commands in a sandbox, and commits signed with an SSH key file fail there with that message. The fix is to add the private key file to the sandbox's `filesystem.allowRead` list. Any sandboxed command can then read the key, so Noor is opening it to more than `git commit`. If her organization restricts `allowRead` to managed settings, she asks her administrator.

GPG signing is a different case: a commit that fails with `gpg: signing failed: No secret key` should be made outside the sandbox.